**An auditor handed me the ID of one Access Transparency activity and asked for proof that it's in our log. Where do I plug the ID in?**

You can't, because Anthropic's transparency log (beta, read through the Compliance API) has no lookup by activity ID. Inclusion proofs, which show that an event sits in the signed log, are requested by position only:

```text
GET /v1/compliance/transparency_log/inclusion?leaf_index={index}
```

Go back to the event as the Activity Feed served it and read its `transparency_log_leaf_index`. That number is the event's position in the log, and it is what you send as `leaf_index`. Since the index arrives on the event itself, a client holding the event holds the index too. You need the event's bytes from the feed anyway, because the proof is checked against them.